**Microsoft Entra ID's 200-group limit and the Claude apps gateway**

Microsoft Entra ID leaves out groups for any developer who belongs to more than 200 of them. The Claude apps gateway relies on the groups that the identity provider sends to log spend by group (Claude Code v2.1.327 or later), so such a developer's `spend.metered` audit events can show `billing_group_ignored: true`, and their cost goes missing from the group's total. To fix it, configure Entra to send fewer groups. Make sure that the reduced set still includes the groups that your settings name.